`client.messages.countTokens(...)` is the Claude API TypeScript SDK method for token counting. It counts the input tokens of a request before that request is sent, which lets a developer estimate the input cost in advance. The call takes the model along with the messages and system prompt to be measured, and the result holds the count in `input_tokens`.

```typescript
const countResponse = await client.messages.countTokens({
  model: "claude-opus-5-6",
  messages: messages,
  system: system,
});
```